**My Create Bundle Domain call for Claude Tag timed out. I assume it's safe to just send it again?**

Yes. The beta Create Bundle Domain request, which adds an allow or block rule for hosts to a Claude Tag Bundle, can be resent after a timeout or a 5xx error:

```
POST /v1/organizations/claude_tag/bundles/{bundle_id}/domains
```

If the Bundle Domain was already stored, the repeated request returns 409. In retry logic, then, a 409 after a timeout or 5xx tells you that the rule made it into storage even though you never saw a successful response to the first attempt.